**An idle Managed Agents session resumes without its files**

A session in a Kubernetes install of self-hosted Claude Managed Agents may come back from a long pause with only fresh repository clones in `/workspace`. That happens when its sandbox stayed stopped past a configured day count and the dispatcher deleted the volume. To prevent it, add the longest gap between messages to the longest outage and configure more days than the total. Stopped time from before the change is included, so volumes can start going within about 5 minutes. The count is no deadline, and archiving is the route for files that must be removed. The setting is `dispatcher.retentionDays` in `cma-values.yaml`, off (`0`) by default.